An agent that forgets what it learned once a conversation ends, and an agent that runs out of context partway through a long job, have two separate problems with two separate fixes. Forgetting between conversations is handled by the memory tool, where Claude records what it learns for later use. A filling context window is handled by context editing, which can clear old tool results and manage extended thinking blocks. Both techniques are demonstrated together in the Claude Cookbook notebook published May 22, 2025 under the title "Memory & context management with Claude Sonnet 4.6".